**Q: What did Duvo deliver for Rohlik Group in week one, and where did the money come from?**

A: Anthropic's case study reports €1.45M in annualized savings in the first week. The figure came from continuous price monitoring and automated supplier outreach by Duvo's Claude-based agents across 120+ SKUs (individual product items) and 15+ suppliers. The case study describes Rohlik Group as Europe's leading online grocer, with more than €1.5 billion in revenue, tracking thousands of commodity-linked SKUs across five markets. Before Duvo, that tracking happened quarterly at best and often not at all. Duvo now monitors continuously, builds negotiation cases, and initiates supplier outreach.